A market-research script walks through a fixed list of questions about snack packaging with Claude. Its author wants to summarize only when doing so makes sense: not too early, and not after the final question.

The Python example for keep-tail compaction on Claude Platform (beta, header `compact-2026-09-04`; older turns summarized, recent turns kept verbatim) gates the step on three checks:

```python
conversation_tokens = response.usage.input_tokens + response.usage.output_tokens
if conversation_tokens > COMPACT_AT_TOKENS and KEEP_TURNS < turn < len(QUESTIONS):
    ...
```

The size must exceed the threshold `COMPACT_AT_TOKENS`. The turn number, counted from 1, must exceed `KEEP_TURNS`, which guarantees that the older part is never empty. The turn must also come before the last one in `QUESTIONS`. Output tokens are added to input tokens because the reply just received is sent again in the next request and counts toward its size.